**New to Claude Code here. I added another repo with `--add-dir`, but Claude seems unaware of the instructions in that repo's CLAUDE.md. How do I turn them on?**

Set the environment variable `CLAUDE_CODE_ADDITIONAL_DIRECTORIES_CLAUDE_MD=1`. Without it, Claude Code doesn't load CLAUDE.md files, `.claude/rules/` or `CLAUDE.local.md` from an `--add-dir` directory.

```bash
CLAUDE_CODE_ADDITIONAL_DIRECTORIES_CLAUDE_MD=1 claude --add-dir ../other-repo
```

`CLAUDE.local.md` has one more condition: the `local` setting source must be active. That source is enabled by default, so the variable alone is normally enough. If the variable is set and only `CLAUDE.local.md` is missing, check whether `local` was excluded from the session's setting sources.